**Our developers all use Claude apps gateway, so I figured our CI jobs running Claude Code should go through it too. Right?**

No. Point CI pipelines straight at your upstream provider, for example Amazon Bedrock. Claude apps gateway is Anthropic's self-hosted proxy between Claude Code and a model provider, and signing in to it is a single sign-on (SSO) step in a browser that a developer has to approve. That flow is built around a person approving the login, so it suits developers and not automated jobs. Keep your developers on the gateway, and configure the pipelines to call the provider that the gateway itself routes to.